**Q: I'm new to building shopping assistants. When a customer describes what they want in their own words, does the commerce-agents shopping agent just pass that sentence to the product search?**

It is told not to. The `search-discovery` skill, which guides the shopping agent in Anthropic's `anthropics/commerce-agents` repository when it turns a described need into a shortlist, gives this instruction: "Word the query in the catalog's vocabulary and leave the customer's phrasing behind."

The agent therefore writes the search query in the terms the store's catalog uses, not in the customer's wording. Only the phrasing is dropped. The skill separately tells the agent to take the budget, recipient, dates, sizes, intended use and dealbreakers from the message and profile and apply them.